**Why accuracy can be lower than the share of True results in the Claude Cookbook RAG evaluation**

The per-question results list in the Claude Cookbook guide on retrieval augmented generation (RAG) can hold more True entries than the accuracy figure reflects. This happens when the judge's reply has no `<is_correct>` verdict tag. The Python code then falls back to a substring test and appends the outcome to the list without adding to the correct-answer count from which accuracy is calculated. Other exceptions raised while judging put False in the list. Both paths are in `evaluate_end_to_end`, whose fallback reads:

```python
is_correct = "true" in response_text.lower()
results.append(is_correct)
```